Autocomplete shows nothing for organization management in the TypeScript project of a climbing-gym membership app. The developer concludes that workspaces and invites can't be handled from the SDK, but his lockfile pins a release from spring 2026.

The Admin API, which manages an Anthropic organization, has three entry points:

```
HTTP:  https://api.anthropic.com/v1/organizations/*
SDKs:  client.beta.organization
CLI:   ant beta:organization
```

The SDK accessor is in every SDK, TypeScript included, in releases from August 26, 2026 on, and it sits in the `beta` namespace. His pinned release predates it, so upgrading brings it in. For quick one-off tasks the `ant` CLI command group serves as well.

One part stays HTTP-only after the upgrade: the legacy but still supported reports `GET /v1/organizations/usage_report/messages` and `GET /v1/organizations/cost_report` are not in the SDKs.